In the `k12-lesson-differentiation` skill (GitHub repository anthropics/k12-teacher-skills), an answer space on a Design page is white space under its prompt with nothing drawn around it. Design pages are the US-Letter pages a teacher exports as a PDF to print. The skill rules out any border, however faint, as well as rounded corners and fill. Claude sizes the space by grade: a 2nd grader's answer needs close to three inches, and a 10th grader's needs at least an inch and a half.